**The `eager_input_streaming` argument of Python's `@beta_tool`**

Python's `@beta_tool` decorator defines tools for the beta tool runner in the Claude SDK, and it passes `eager_input_streaming=True` through to the tool definition. With that option, the Claude API stops buffering the tool's input parameters, so fragments reach the client while Claude generates them. The setting is ignored on non-streaming requests. The cost is that the API gives up its usual validation of the parameter, which leaves that job to the client side.

```python
@beta_tool(eager_input_streaming=True)
def save_report(title: str, body: str) -> str:
    ...
```